**Q: If the Claude Compliance API never logs an environment's init script, what good is the event? Someone could replace it with another script of identical length and the byte counts would match.**

A: The SHA-256 digest covers that case. In an `environment_updated` activity from `GET /v1/compliance/activities`, the `init_script` entry carries `previous_sha256` and `current_sha256` alongside the sizes. When a script is swapped for a different one of the same length, `previous_size_bytes` and `current_size_bytes` are equal, but the digests let an auditor detect the swap.

The digest also lets you match an event to the live init script, which Claude Code calls the setup script. Compute the SHA-256 of the live script's UTF-8 bytes in lowercase hex and compare it with the recorded value. The script text is never recorded.